**Project ID versus project number when applying to CVP**

The project number is the wrong value to type when connecting a project to Anthropic's Verification Portal; the field calls for the project ID. With the ID entered, the applicant runs the displayed `gcloud` command to complete setup. Users of Claude Platform on Google Cloud or Google Cloud Agent Platform follow these two actions, which form the Google Cloud linking step of a Cyber Verification Program (CVP) application.